# Troubleshooting: Get Eligibility List fails on Google Cloud (Anthropic managed)

**Situation.** A platform calls Get Eligibility List, the beta Claude API endpoint that reads one version of an eligibility list (the organizations that Anthropic has determined meet a policy's definition), and the status is not 200.

**Start with the error code.** This endpoint has two codes of its own, and each arrives in the response body as the value of `error.details.error_code`:

| Code | HTTP status |
|---|---|
| `eligibility_list_not_found` | 404 |
| `authorization_check_unavailable` | 503 |

The general HTTP errors are possible as well, so a failure does not always match a row in this table.

**Check the ID after `eligibility_list_not_found`.** The final path segment is `eligibility_list_id`, the endpoint's one path parameter. It must be the ID of the version to read, a string that begins with `elst_`, such as `elst_011CZkZEw1jJdr7oATSiWoB2`. A policy value such as `efs_edc_20261119` is not a version ID.

**Check approval.** Only platforms that Anthropic has approved for this can call the endpoint.

**Compare the request with this form.**

```bash
curl https://claude.googleapis.com/v1/projects/$ANTHROPIC_GOOGLE_CLOUD_PROJECT/locations/global/claudeOrganization/invoke/v1/user_profiles/eligibility_lists/$ELIGIBILITY_LIST_ID \
    -H 'anthropic-version: 2026-10-21' \
    -H 'anthropic-beta: platform-efs-attestation-2026-11-05' \
    -H "Authorization: Bearer $(gcloud auth application-default print-access-token)"
```

On Google Cloud (Anthropic managed), the host is `claude.googleapis.com`. The path names the project, then continues with `locations/global/claudeOrganization/invoke` before the route `/v1/user_profiles/eligibility_lists/`. The bearer token is the output of `gcloud auth application-default print-access-token`. Confirm too that the version header reads `2026-10-21` and the beta header reads `platform-efs-attestation-2026-11-05`, and that both shell variables in the URL are set.